**Q: What are the break-check tasks in single-agent-loop-kit's support-desk eval for?**

Tasks t13 to t19 in `evals/golden.jsonl`, tagged `break-check`, exist to notice a change breaking something, not to cover a domain. The answer key in anthropics/single-agent-loop-kit maps them like this:

- t13: a dropped handoff
- t14: a lost rule
- t15: a wrong pick
- t16 and t19: unhappy paths, with a missing serial number and a nonexistent one
- t17 and t18: lost threads over two turns

All seven fail on any write the task did not ask for. The shortcut break is covered elsewhere, by t01 to t03, which grade the date and status. The key admits coverage is still thin, with no unknown order number and only one loosely worded ask.